**The `acknowledged_at` field of `BetaSelfHostedWork`**

`acknowledged_at` belongs to `BetaSelfHostedWork`, the beta Claude API object that represents a work item, or unit of work, in a self-hosted environment. The field records when the work item was acknowledged and assigned to a self-hosted sandbox. Its type is string or null, and a string value is a timestamp in RFC 3339 format.